**Q: There's a line called "No API key" on our Claude Console Cost page. How can there be usage without a key?**

Developers can sign in to Claude Code without an API key, and their activity still gets reported. The **No API key** entry includes the Claude Code usage of those developers. You'll find the same entry on the Usage page as well as the Cost page.

To find out which people are behind the usage, change **Group by** to **User** on either page. That view needs a role able to see all members and workspaces, Admin for example.